**An Owner gave me a setup token for the correct tunnel. How do I pass it to setup on Docker Compose, and will it overwrite my CA?**

For a Claude Enterprise MCP tunnel with a setup-issued server certificate, run this from the deployment directory right after removing the stored domain, and paste the token at the prompt:

```bash
(
  printf 'Setup token: '; read -rs API_TOKEN; echo
  export API_TOKEN
  docker compose run --rm -T -e API_TOKEN setup </dev/null
)
```

Your certificate authority (CA) stays. The setup component writes its CA and the proxy's server certificate to `data/`, and it keeps a CA that it finds there. A successful log ends with `init completed successfully`. For a research preview tunnel in claude.ai, this correction procedure applies only on release 3.0.0 or later.